An engineering manager who maintains a live product wants to know where an AI coding tool fits in an established team's routine, apart from quick experiments. Adalat AI, a legal-tech nonprofit in India, offers one example. According to Anthropic's case study, its core engineering team uses Claude Code for four jobs: architecture validation, feature development, rapid bug resolution, and an additional layer of code review. The case study reports gains of around 50% for Adalat AI's core platform and engineering teams, which maintain and actively develop a product running in 20% of all courts in India every day. It describes that result as output equivalent to a team 50% larger.